A deployment automation agent streamed its work and, halfway through writing a tool call, stopped with a refusal although backup models were configured. `stop_details.recommended_model` was `null`. Server-side fallback, the Claude API beta (`server-side-fallback-2026-07-01`) that retries refusals on another model, makes no further attempt while a tool-use block is open in a stream. The previous model's refusal comes back, and the open block's input can be cut off. A non-streaming request without a schema is retried at that point.

Other causes produce the same refusal with `null`:

- The refusal's category is excluded.
- Default routing has no model for the category.
- A compaction summary was declined.
- A workspace rate limit of 0 blocks the fallback model.

Because `null` covers all of them, the agent needs its own path for `stop_reason` of `refusal` even with `fallbacks` set.